**Representing expensive or batch work on an MCP server**

A Model Context Protocol server may run a costly computation, process a batch request, or sit in front of an external job API. For these cases the fitting construct is a task, from the MCP Tasks extension in SEP-2663 (created 2026-04-27). A task tracks the execution state of the request so the client can poll and fetch the result afterward, which lines up naturally with external job APIs. Because SEP-2663 records the design as accepted, later changes are found in the current specification.